**Keeping Code sessions behind the proxy**

To stop local Code sessions in Claude Desktop on 3P from bypassing the proxy, look at what the proxy auto-configuration (PAC) script returns for the inference endpoint. A bypass reaches every host, even those the script routes only through the proxy. It occurs when the proxy accepts no connection, the inference endpoint can be reached directly, and the script offers one proxy plus a direct option for that endpoint and for an ordinary website alike. The entry to remove from the inference endpoint's answer is `DIRECT`.